Mei runs systems for a public library network. A colleague built tools that let a language model search the catalog, and she has been asked to draft a test for them. She wants to know how many questions to write and what a good one looks like.

The MCP Server Evaluation Guide from Anthropic's mcp-builder skill calls for 10 human-readable questions to test an MCP server, which provides tools to an LLM. Answering them must require only read-only, independent, non-destructive and idempotent operations, where idempotent means that repeating an operation has no further effect. Each question should be realistic, clear and concise, and unambiguous. It should also be complex, needing potentially dozens of tool calls or steps, and answerable with a single, verifiable value identified in advance. Mei therefore works out each of the 10 answers herself before any LLM attempts the questions.